Getting a sampling value past the `anthropic` Python SDK 1.x signature with `extra_body={"temperature": 0.2}` settles only the client side. The Claude API must also allow the field, and that turns on the API version the code sends. Under `2023-06-01`, `temperature`, `top_p` and `top_k` remain part of the API, with acceptance varying by model: Claude Sonnet 4.6 takes them, and Claude Opus 4.7 returns a 400. The version where no choice of model helps, because all three are rejected across the board, is `2026-10-21`.